**Q: Could someone paste a working values file for the sandbox half of self-hosted Claude Managed Agents on GKE, plus the install command?**

Save this as `cma-values.yaml`, with your own registry and API endpoint:

```yaml
platform: gke
image:
  registry: us-docker.pkg.dev/my-project/cma
egress:
  mode: publicInternet
  clusterCIDRs:
    - 203.0.113.10/32   # the cluster's API endpoint
  cmaServer:
    pods:
      namespace: cma-server
      matchLabels:
        anthropic.com/role: server
    port: 8400
```

The `egress.cmaServer` block opens the path from sandboxes to your servers. Copy in the `release` line from `cma-server-values.yaml`, and add a `gke` DNS line if the cluster uses Cloud DNS for GKE or NodeLocal DNSCache. Because `publicInternet` lets sandbox code send any data it can read to the internet, pick a narrower mode first if your agents handle sensitive data or untrusted content. Then, from the release archive's top directory, run:

```bash
helm install cma kubernetes/chart --namespace cma -f cma-values.yaml --wait
```